# FAQ: when the environment decides whether MCP images arrive

The MCP connector lets the Messages API call tools on remote Model Context Protocol (MCP) servers. Images from those tools are in beta and need `mcp-client-2026-11-21` as the only MCP beta header. These answers assume that the header is set.

**Does every model that supports the connector return images?**
No. On Claude Mythos Preview and on Claude 4.7 or earlier models, such as `claude-opus-4-7`, the API leaves images out every time.

**Does the platform matter?**
It does on Microsoft Foundry, where a deployment hosted on Azure never gets images from MCP tools.

**What happens when a fallback model steps in?**
An image that the tool returns after the fallback model takes over can be left out.

**Can account settings have an effect?**
Yes. The API can omit images when the organization or workspace uses customer-managed encryption keys, Access Transparency or zero data retention.

**Can something else in the request cause an omission?**
Two request-level cases are known. One is turning on tool result clearing. The other is including a tool or MCP server that the API recognizes as a health or finance service. In both, omission is possible, not certain.

**Does a dropped image fail the call?**
The response continues. A `text` block takes the image's position in the `mcp_tool_result` content, and Claude receives that block just as the application does.

**Is the substitute text safe to search for?**
It states that an image was left out, but its wording can change. Reading each block's `type` before treating it as an image is the dependable test.